**Our SDK versions are pinned and old. Can I skip the helper and just pass `thread` as a parameter without upgrading?**

Releases below the minimum lack the parameter as well. For message threads (beta on the Messages API), the thread helper, the `thread` request parameter and the tool runner's `thread` option are all available only from these Anthropic SDK releases onward:

| SDK | Minimum release |
| --- | --- |
| TypeScript `@anthropic-ai/sdk` | 1.2.0 |
| PHP | 1.2.0 |
| Python `anthropic` | 2.2.0 |
| Ruby | 2.2.0 |
| Go `github.com/anthropics/anthropic-sdk-go/v2` | v2.2.0 |
| Java | 3.2.0 |
| C# `Anthropic` | 13.2.0 |

Rust is a separate case: its SDK has the `thread` parameter but no helper.